**Q: How do we get Claude to catch defects before the PR instead of after?**

For the Test stage, Anthropic's article "The path to an AI-native SDLC" suggests moving up its Crawl, Walk, Run maturity scale. At Walk, the team's CLAUDE.md file tells Claude to run the build, tests and lint before saying the work is done. Claude fixes problems and shows the results, and engineers step in if it gets stuck or needs a decision. At Run, Claude also uses verification loops before a pull request opens, with skills like `/code-review` to find bugs and `/verify` to check that the change works in the app. Evals, test cases built on real tasks, show whether changes to Claude's setup make its work better or worse.